**The `q` parameter**

In a Claude Desktop SSH link (`claude://code/new`, Desktop v2.110.0 or later), the optional `q` parameter carries URL-encoded text for the prompt box of the new Claude Code session. Desktop places that text in the box, replacing anything the user had typed but not yet sent. It doesn't send the prompt, so sending remains the user's action.

```text
claude://code/new?ssh_host=build.example.com&q=Investigate%20the%20failed%20deploy
```